**Q: How do I get Slack's own ID for a workspace out of the Anthropic Terraform provider?**

Read `slack.workspace_id` on the `anthropic_beta_claude_tag_slack_workspace` data source, which describes a Slack workspace your organization has connected, itself or through its Slack Enterprise Grid. The `slack` block is read-only, and its one attribute is the string `workspace_id`. That string is Slack's identifier for the workspace. It starts with `T`, as in `T0123ABCD`.

```hcl
data "anthropic_beta_claude_tag_slack_workspace" "main" {
  id = "slws_..."
}

output "slack_id" {
  value = data.anthropic_beta_claude_tag_slack_workspace.main.slack.workspace_id
}
```

The data source's top-level `id` is a different value that starts with `slws_`. The provider is in public beta, so breaking changes may require updates to your configuration.